Responses from Claude in Microsoft Foundry feel slower this week, and more calls seem to be failing. Latency, error rates and API usage are what Azure Monitor tracks, so it fits that first question. Digging further means running queries over the request/response logs and analyzing the results, which is the role of Azure Log Analytics.